Panorama's Claude integration enables school districts to do three things, according to Anthropic's case study on the K-12 company: identify patterns across previously disconnected information, detect at-risk students earlier, and develop tailored support strategies. The case study also says Claude streamlines educators' work by automatically generating insights that would otherwise require hours of manual analysis.